**Q: Can my Claude Code mod set messages in Georgia with a fallback stack in the Desktop app's Code tab? What other type settings exist?**

Named fonts and stacks aren't accepted. In the `style` object passed to `$.theme.set`, `fontFamily` is a one-item list, and the item must be `sans`, `serif`, `mono`, `cursive`, or `code`. The value `code` selects the app's code font. `$.theme.set` rejects any other value, so choose `['serif']` for a serif look:

```javascript
const style = {
  Text: { fontFamily: ['serif'], fontSize: 15, lineHeight: 22 },
}
```

The full set of text properties is `color`, `fontFamily`, `fontSize`, `fontWeight`, `italic`, `letterSpacing`, and `lineHeight`, with sizes written as numbers of points. Message styles need Claude Code v2.1.329 or later in the Code tab.